**SSH remote sessions in Claude Desktop: what runs on the host**

An SSH remote session in Claude Desktop places two programs on the host, which is the machine that the user connects to over SSH. One is a remote server, and the other is the Claude Code engine. Because both run on the host itself, an administrator should compare each host with the requirements for SSH remote sessions before any user connects to it. Those requirements cover the operating system, shell, home directory, SSH server, and network access.